A closing checklist limited to consents would miss much of what must happen before an M&A deal closes. Payoff letters, lien releases and change-of-control employment releases belong on it, as do indemnity escrows, R&W (representations and warranties) insurance deliverables and issue-specific holdbacks. So do regulatory filings and approvals, shareholder votes and other corporate approvals, and change-of-control, anti-assignment or MFN-triggering (most favored nation) consents from counterparties. All five categories are routed to `closing-checklist` by `diligence-issue-extraction`, a skill in the corporate-legal plugin of Anthropic's claude-for-legal repository.